**A successful link followed by refused requests**

A customer may finish linking their Claude organization to your OAuth app and still have each Claude API request billed to them refused. That can happen when a cloud marketplace (AWS, Google Cloud, or Azure) bills the organization: the refusal comes either at link time or later, on every customer-billed request. Subscription-only organizations fail earlier, because they can't complete a link in the first place. Both behaviors belong to Linked billing, the beta Claude Platform OAuth feature through which customers pay for the Claude usage in your product.